**Q: I'm new to MCP tunnels in Claude Enterprise. Setup just passed. Should I hang on to the setup token in case the stack needs it while running?**

Revoke it now. The setup token is the credential that the stack's setup component uses, and a running install has no need for it. Keeping it alive carries a risk: until the token is revoked or expires, whoever holds it can add a certificate authority (CA) to the tunnel or revoke one.

That matters in particular if your forward proxy intercepts TLS, because such a proxy can read any setup token. Ask an Owner to revoke the token under **Setup tokens** on the tunnel's page as soon as setup passes, and then check the tunnel's CAs.